**Questions about the two tokens in MCP Tunnels**

MCP Tunnels (private beta) links Claude to privately hosted MCP servers. It involves a Tunnels API token, used for provisioning, and a tunnel token, used by cloudflared, Cloudflare's tunnel agent.

*Is the API token safe if I pass it with `--set api.token`?*
It stays out of your Helm values file, but a copy lands in Helm's release history, held in `sh.helm.release.v1.*` Secrets. Encryption at rest is not the Kubernetes default for Secrets, so the token is recoverable from the cluster until you revoke it. Revoke it as soon as the install completes.

*How do I rotate the tunnel token under Helm?*
Increment `tunnel.tokenVersion` in the values file and generate a fresh API token. Then run `helm upgrade` with `--version` and your values file, adding `--set api.token="$API_TOKEN"`. That new API token also needs revoking after the upgrade.

*How do credentials arrive if I apply manifests with kustomize?*
Rendering with `helm template` and applying through kustomize overlays or `kubectl apply` calls for external mode, `setup.enabled: false`. You provision the tunnel separately with the Tunnels API and supply pre-created Secrets. Their names go in `external.tunnelTokenSecretName` and `external.serverCertSecretName`.

*Where does the tunnel token go in Docker Compose?*
The `cloudflared` service takes it as the `TUNNEL_TOKEN` environment variable:

```yaml
command: tunnel --no-autoupdate --config /etc/cloudflared/config.yaml run
environment:
  - TUNNEL_TOKEN
volumes:
  - ./config/cloudflared-config.yaml:/etc/cloudflared/config.yaml:ro
```

That service runs the `cloudflare/cloudflared` image, and you can check its pinned digest on Docker Hub.